**Two datasets out of twelve**

Kwame is a data engineer at a meal-kit company whose Google Cloud project has twelve BigQuery datasets. The support team needs Claude to answer questions from just two of them, orders and deliveries, and Kwame wants to know which permissions to assign.

For the BigQuery connector in Claude Tag, the product behind `@Claude` mentions in channels, the service account that Claude signs in with needs two roles:

* **BigQuery Data Viewer** (`roles/bigquery.dataViewer`) on each dataset Claude should query.
* **BigQuery Job User** (`roles/bigquery.jobUser`) on the project, so the service account can run query jobs.

Kwame grants Data Viewer on the orders and deliveries datasets individually. He does not grant it on the project, because dataset-level grants are what keep Claude's reading limited to those datasets. Together the two roles let Claude run read-only queries against them.